**An unexpected change on the cloud bill**

Tomás looks after spending for a team whose coding agents run on Google Cloud's Agent Platform. After the developers updated their dependencies, he noticed that sessions finished sooner and were charged at a different rate, though nobody had edited the configuration.

The cause was a setting that was already in place. The agents are built on the Claude Agent SDK for TypeScript and pass `fastMode` in `settings`. Version 0.3.354 changed sessions on Google Cloud's Agent Platform that pass `fastMode` to run fast on Opus 5.6, the new default, and to bill at the fast mode price.

Tomás asks the developers to search their code for `fastMode` in `settings`. Where the speed is worth the fast mode price, the setting stays. Where it was a leftover, they take it out, since the change concerns the sessions that pass it.